**When a deletion is passed to a second shell**

Suppose Claude proposes `bash -c 'rm -rf ~'`, where the removal of your home directory sits in a quoted string given to another shell. Claude Code still examines that string. It does the same when the shell receiving `-c` is `sh`, `zsh` or another similar POSIX shell. Such strings are called inline scripts, and the inspection belongs to the critical-path check on `rm` and `rmdir`. Recognition doesn't always lead to a prompt: the sandbox's auto-allow mode can approve some of these recognized removals unprompted, except in plan mode and, from v2.1.345, in auto mode.